# Worked Example: A Split Posture in Claude Enterprise

Pluto is an example fintech with five business units: Retail, B2B, Payments & Trust, Platform, and Ops. Its customization posture, the rule for who may create and spread skills and plugins in Claude Enterprise, is split in two.

**Most groups: open build, reviewed spread.** Members build freely and share within their group, and anything headed beyond the group goes through a named reviewer in that group. This posture suits an organization that wants experimentation and has a CoE or champions group to vet what travels past the builder. Its settings are Skill sharing on and Publishing set to "Requires review", so member submissions stay out of the organization library until approved.

Consider a Retail member who submits a summary-formatting skill under that setting:

1. The submission waits for an Owner, or someone whose role has Libraries set to "Can manage".
2. The author can't approve it, even with one of those roles.
3. The approver decides whether the skill goes to everyone or to specific groups.
4. When the author submits a revised version, that version waits for approval too.

**Payments & Trust: approve-first.** Nothing built in this group is shared at all until it is approved. Pluto enforces the rule through its reviewer and its policy.

An organization that wants the product itself to hold part of such a rule can use a custom role, which can switch off skill sharing and project sharing for one group's members. The other groups keep the looser posture.